**I'm back after six days with my laptop off. Will Claude Code Desktop fire my daily task six times in a row to make up for it?**

No, it runs once. When the app starts or the computer wakes, Claude Code Desktop checks each local scheduled task for runs missed during the last seven days. If it finds any, it starts exactly one catch-up run, for the most recently missed time, and discards everything older. Your daily task that missed six days therefore gets a single run on wake. Desktop shows a notification when a catch-up run starts.